**Questions and answers: memory, dreaming and Claude Managed Agents at Code w/ Claude 2026**

*Which Code w/ Claude 2026 session dealt with self-learning agents?*
The session was called "Memory and dreaming for self-learning agents." Its page on claude.com summarizes the theme in one line: "How memory and dreaming turn Claude Managed Agents into self-learning systems."

*Which product was the talk about?*
It concerned Claude Managed Agents. Memory and dreaming were the two elements that the summary credited with making these agents self-learning.

*What does dreaming do, according to the session's description?*
Dreaming verifies memory and enriches memory. The talk walked through how it does both.

*When does dreaming act on memory?*
The description of "Memory and dreaming for self-learning agents" places that verifying and enriching work between sessions.

*Did the talk cover anything besides dreaming?*
Yes. It also went through design considerations for memory architectures, so the talk addressed both how memory is designed and how dreaming checks and adds to it.

*Can the session be watched after the event?*
The claude.com page for this Code w/ Claude 2026 session includes a "Watch recording" option.